Claude Platform's Models overview uses two criteria when it compares Claude models. Cost is one of them, and capability is the other. Since a developer sees both in the same comparison, the overview helps with judging whether the model used in a first Claude API call is also the right one for later work. It is suggested reading for the stage when the Messages API basics are already comfortable.